One quarterly update has to reach several kinds of readers at a housing cooperative. The secretary will present it at a meeting, absent members will go through it alone later, and a few prefer something laid out like a sheet of paper. She doesn't want to maintain separate versions. Docfarm, a plugin in the Claude marketplace that turns documents into shareable links, lists four ways to present a link: as slides, as a self-reading deck, as an A4 layout, or as a web portal. Slides fit the meeting, a self-reading deck fits the absent members, and the A4 layout fits those who want a page format. According to Docfarm's listing, the format automatically matches the viewer's preferred way to consume the content.